**Q: I added one variable to `env` in my TypeScript Claude Agent SDK options, and now the agent doesn't seem to have my API key or `PATH`. I assumed it just added to what was there. What happened?**

It doesn't add. In the TypeScript Agent SDK, `env` replaces the whole environment of the Claude Code subprocess that runs your session, so inherited variables such as `PATH`, `HOME`, and `ANTHROPIC_API_KEY` disappear. Spread `process.env` into the object to keep them, then list your own values after it:

```typescript
const options = {
  env: { ...process.env, ANTHROPIC_BASE_URL: "https://gateway.example.com" },
};
```

Merging is how the Python SDK behaves, which may be where the assumption came from. When `env` is left unset, the subprocess simply inherits your environment.